**Seeing hook status across many computers**

Running `/status` in Claude Code reports on only the machine where it runs. An admin who delivers hooks from the Enterprise Admin Console and wants to check each machine that sends telemetry needs the organization's own OpenTelemetry collector. Setup takes two steps in the console. First, complete the **OTLP endpoint** field on **Telemetry & updates**. Second, so that records carry the machine's name, place this entry next to `hooks` in the **Claude Code** page's JSON:

```json
{
  "env": {
    "OTEL_RESOURCE_INCLUDE_HOST": "1"
  }
}
```

The name reaches the collector, and Anthropic doesn't receive it from Claude Code.